A trainer recording Claude Code screencasts for new hires keeps cropping out the line that follows each response, such as "Cooked for 1m 6s · done 6:05 PM". Editing every clip by hand is slow.

That line is the turn duration message, and the `showTurnDuration` setting shows or hides it. It is a Boolean whose default is `true`, so the message appears after every response until it is switched off. The trainer can turn off **Show turn duration** in `/config`, or put the key in any settings file (user, project, local, or managed):

```json
{
  "showTurnDuration": false
}
```

One leftover can matter on a machine that has run older versions: a value stored in `~/.claude.json` by an older Claude Code version still applies when no settings file sets the key.